**Code review: a Python settings module for Claude Mythos 5**

A pull request adds these application constants, used for routing and cost estimates. They are the team's own variable names, not SDK parameters.

```python
BEDROCK_MODEL_ID = "claude-mythos-5"
CACHE_READ_FRACTION = 0.10   # applied to every Claude model
BATCH_BETA_HEADER = "output-300k-2026-03-24"
BATCH_DISCOUNT = 0.50
```

**`BEDROCK_MODEL_ID` is wrong.** Amazon Bedrock identifies the model as `anthropic.claude-mythos-5`. The bare `claude-mythos-5` is the ID for the Claude API, Microsoft Foundry, and both the Google managed and Anthropic managed forms of Claude Models on Google Cloud.

**`CACHE_READ_FRACTION` cannot be global.** This value is the price of a prompt cache read as a share of base input price. Ten percent is right for Claude Mythos 5, where a read costs $1 per million tokens against $10 for input. The share is only 2.5% on Claude Fable 5.2, Claude Mythos 5.2, Claude Fable 5.1 and Claude Mythos 5.1, and 5% on Claude Opus 5.6, Claude Opus 5.5, Claude Sonnet 5.6 and Claude Sonnet 5.5. Key the value by model. Add Claude Mythos 5's write rates as well: $12.50 per million tokens for the 5-minute cache and $20 for the 1-hour cache.

**`BATCH_BETA_HEADER` should not be tied to this model.** That beta header permits up to 300k output tokens on the Message Batches API for Claude Opus 5.5, Opus 5, Opus 4.8, Opus 4.7 and Opus 4.6, Claude Sonnet 5.5, Sonnet 5 and Sonnet 4.6, and Claude Haiku 5.5. Claude Mythos 5 is not listed among them.

**`BATCH_DISCOUNT` is correct.** The Batch API halves both Claude Mythos 5's $10 input rate and its $50 output rate per million tokens.